Running assertions automatically, row by row, is the reason a column was added to the test data in Anthropic's claude-cookbooks Retrieval Augmented Generation (RAG) evaluation, which uses Promptfoo. That column is called `__expected`. The data underneath it is reused from the notebook `guide.ipynb` and was divided into two CSV files, both of which carry the column: `retrieval_dataset.csv` and `end_to_end_dataset.csv`.